A school's timetable MCP server recently handed its logins to an outside identity provider. Mei, who maintains it, left the old published settings in place, and they still name the school's own address. Teachers now begin signing in through the Claude connector and get "Authorization with the MCP server failed."

This fits an issuer mismatch. The issuer is the party that signs the tokens, and the authorization server metadata that Claude reads during OAuth discovery advertises it in the `issuer` value. For a Claude connector, that `issuer` value must match the issuer that actually signs the tokens. When tokens come from a third-party identity provider but the metadata advertises a different issuer URL, validation can fail.

Mei should compare the `issuer` in her authorization server metadata with the issuer signing the tokens, then correct the metadata so the two match.